# Arguments in Claude Code skills

A Claude Code skill is a `SKILL.md` file of instructions that you can invoke by typing `/skill-name`. Whatever you type after the command becomes the skill's arguments, and placeholders in the skill's content decide where those arguments land. There are three kinds of placeholder.

**The whole string.** `$ARGUMENTS` always expands to the full argument string exactly as it was typed. A skill doesn't need a placeholder to see its input: when no placeholder receives an argument, Claude Code appends the arguments in the form `ARGUMENTS: <value>`.

**One argument by position.** `$ARGUMENTS[N]` selects a single argument, counting from zero, and `$N` is the short form. The first argument is therefore `$ARGUMENTS[0]` or `$0`, and the second is `$1`. Indexed arguments follow shell-style quoting, so a value of several words needs quotes to stay together:

```text
/my-skill "hello world" second
```

Here `$0` becomes `hello world` and `$1` becomes `second`.

**One argument by name.** The `arguments` list in the frontmatter gives names to positions, in order:

```yaml
arguments: [issue, branch]
```

With this declaration, `$issue` expands to the first argument and `$branch` to the second.

Indexed and named placeholders differ when the caller supplies too few arguments. An indexed placeholder with nothing to fill it stays in the content as written, so a `$2` remains `$2` after an invocation with one argument. A named placeholder with no matching argument expands to an empty string, so `$branch` disappears from the text when only an issue was passed.